Priya is building a dashboard for her lab, where an MCP server runs long protein simulations. She has been inventing her own labels, such as "pending", "busy" and "stopped", and they don't line up with what the server reports.

The Model Context Protocol's Tasks Extension fixes the vocabulary for her. It is described in SEP-2663, created 2026-04-27 and now Final; the SEP is kept as a historical record, and the current MCP specification is authoritative. A task is a durable state machine that tracks a `tools/call` request running asynchronously, and its `status` takes one of five values:

```typescript
status: "working" | "input_required" | "completed" | "cancelled" | "failed";
```

`working` means the request is being processed at the moment. `cancelled` means the request was cancelled before it completed. Priya can map her dashboard onto these five values directly and drop her private labels.